An IT technician has a Linux server and a designer's Apple silicon laptop, and she needs to know which can host sandboxed agent sessions. The README of the OpenShell demo in `anthropics/claude-quickstarts`, a Claude Managed Agents example, gives conditions for both. According to it, NVIDIA OpenShell, the runtime that confines each session's sandbox, runs on Linux 6.2 or later with the Landlock kernel feature enabled. Landlock is what enforces the file paths in the policy. On Apple silicon Macs, OpenShell runs through Docker Desktop with host networking on and Enhanced Container Isolation off. She checks the kernel version and Landlock on the server, and those two Docker Desktop settings on the laptop. NVIDIA's OpenShell support matrix has the versions.